A freight broker's quoting tool asks several carriers for prices through custom tools, which are functions that its Python client runs for a Claude Managed Agents (beta) session. The developer is unhappy that lookups run one after another, and he has started a home-made table of pending calls so that a redeploy doesn't lose track of them.

Anthropic's reference custom tool loop for Python addresses both complaints. It derives the state of each call from the session's own events, which is what lets it reconnect after a drop or resume after a restart. It also answers calls side by side, so carrier lookups can overlap.

Failed sends are retried as well. Its `send` helper waits 10 seconds and tries again on status 408, 409, 429 or 500 and above, raises on 401 or 403, and drops the event on other refusals that a retry cannot change.